**A conversation about the `setup` binary and MCP tunnel credentials**

Two engineers were preparing an MCP tunnel on Claude Platform, the research preview feature (access by request) that exposes private MCP servers to Anthropic's back end.

"What does the stack need at runtime?" asked the newer one, meaning the proxy and cloudflared containers.

"A tunnel token, so that cloudflared's outbound connection is authenticated, and a server certificate for the proxy to present in the inner TLS handshake with Anthropic's back end. A CA registered on the tunnel has to sign that certificate."

"Who creates them?"

"Either the setup component or we do. With programmatic access, the `setup` binary from the `mcp-proxy` image authenticates to the Tunnels API using Workload Identity Federation. It then fetches the token, generates the CA and certificate locally, and registers the CA. No long-lived secret passes through our hands."

"Is there a precondition?"

"A federation rule with the `workspace:manage_tunnels` scope. Helm calls this Managed mode. It is `setup.enabled: true`, which is the default, and the binary runs as the setup Job, a pre-install hook. Compose has it as the `setup` service profile. The same binary provides `renew-cert`."

"And if we have no such rule?"

"Then we use the manual flow, which Helm names External mode, with `setup.enabled: false`. The setup component never runs. We copy the token out of the Claude Console, make the CA and server certificate ourselves with something like `openssl`, register the CA in the Console, and pass the token and certificate to the stack as secrets."

"So the containers need the same two credentials either way?"

"Yes. The modes differ in how those credentials reach the stack."